**Q: If the Claude Security plugin analyzes the guard on every security check, that catches all the config-driven bypasses, right?**

A: It doesn't, and the plugin's configuration interaction audit (stage 3 of the attack-surface-analysis skill for Claude Code) adds a check for this. It looks at the inverse route: option-gated paths that reach the same protected handlers or resources without traversing the enforcement point at all. The enforcement point is the code location where the check executes.

These bypasses never appear in the enforcement point's own guard. To find them, the audit enumerates the paths that reach the protected resource and checks its list of interaction patterns. One listed pattern is fallback downgrade, where a strict option is paired with a compat or legacy option whose path skips the strict check.